# Five mistaken beliefs about Enterprise Admin API keys

A scope is a permission selected on an Enterprise Admin API key for Claude Enterprise. Each belief below sounds plausible and is wrong.

**"A key that can write something can also read it."** Write and delete scopes leave the read endpoints uncovered. A key holding only `write:plugins` can upload plugins, but calling the Plugins API read endpoints takes `read:plugins` as well.

**"So the IP allowlist always needs two scopes."** This is the one exception. `write:ip_allowlist` both reads and replaces the organization's IP allowlist, and no other write or delete scope includes reading. The IP allowlist endpoints are in beta.

**"The audit scope reads everything."** `read:org_audit` spans several APIs, but the Spend Limits API and the analytics APIs are outside it. Reading those takes their own scopes, `read:spend_limits` and `read:analytics`. A second key is unnecessary, since one key can carry scopes from several APIs.

**"An audit key sees every linked organization from the start."** Linked organizations are the Claude Enterprise organizations held by the same parent organization. A new key with `read:org_audit` reaches just the one it was created in. Even a `read:org_audit` key that does reach all of them has a limit: it reads the Compliance API of every linked organization, but the Plugins API only of those with access to it.

**"It makes no difference where I create the key."** For Compliance API scopes, such as `read:compliance_activities`, it does. On a new key they extend to all linked organizations only when the key is created at admin.claude.com. These scopes also work only while the Compliance API is on.